Jonas is a technical writer who follows the Model Context Protocol (MCP) closely but does not write code. He wants to help, and he has also been assembling his own summary of how the community is doing because he cannot find a regular one.

Both needs appear on the roadmap of the MCP Governance Working Group, the group that looks after MCP's governance processes and contribution culture. Its charter lists a "Ways to contribute beyond code" page and a "State of MCP Community" cadence together with its first published post. Each item has the status Planning and a target date of 2027-05-31, and neither has a champion yet: the charter shows TBD for both. Jonas can ask about either in the `#governance-wg` Discord channel, where the group holds open Q&A, since it does not run office hours of its own.